# Test plan: a service that manages workflow-enabled agents

The service under test creates and updates Claude Managed Agents (beta) agents of type `multiagent_20261001`. Skip the suite on Amazon Bedrock, which lacks this type. A workflow run is the server's background execution of a program the agent wrote to coordinate many agents.

## Update semantics (type unchanged)

- **T1, list replacement.** Store agents X and Y in `subagents.predefined_agents`, then send a list holding Z. Expect Z alone. A service that "adds" an agent has to send the full list.
- **T2, changed setting type.** Send `workflows` with a `type` different from the stored one. Expect the stored setting to be replaced and the fields not sent to take defaults.
- **T3, payload shape.** Assert that the serializer writes `type` on every object, and `model` on an enabled `advisor`.

## Reserved tool prefix

- **T4.** Update an agent that has a custom tool named `ant__notes` without changing its tools. Expect a 400 error.
- **T5.** In one update, send `tools` with that tool renamed or removed and enable `workflows`. Expect the prefix error to be gone.
- **T6.** Create a session whose agent is clean but whose `workflows.predefined_agents` includes an agent with an `ant__` tool. Expect a 400 error. Repeat with the subagent list and with the session's own agent.

## Session budget

- **T7.** Assert that the budget, which caps session spend including runs, is supplied at session creation, since it cannot be added afterward. Amounts are in cents.
- **T8.** Let a session reach its budget. Expect runs to pause, then resume once the budget is raised or removed.
- **T9.** Repeat T8 with a run that an interrupt also paused. Expect that run to stay paused.